**Cheat sheet: sending a Claude user profile ID from a multi-language codebase**

Teams that call Claude from several languages need the same value in each: the `uprof_` ID of the end customer's user profile, the record that separates that customer's traffic from everyone else's. On the Claude API, it travels in the `anthropic-user-profile-id` header. The Anthropic SDKs and the `ant` CLI add that header once you set their option.

| Tool | Option |
| --- | --- |
| Python | `user_profile_id` |
| Java | `.userProfileId()` |
| PHP | `userProfileID` |
| C# | `UserProfileID` |
| Go | `UserProfileID` |
| `ant` CLI | `--user-profile-id` |

In Python, with `profile_id` read from your customer record:

```python
client = anthropic.Anthropic()

message = client.messages.create(
    model="claude-opus-5-6",
    max_tokens=1024,
    messages=[{"role": "user", "content": "Hello, Claude"}],
    user_profile_id=profile_id,
)
```

**The header works the same way on other request types**

- Token counting requests take it.
- Message Batches take it, and it covers every request in the batch. A batch that mixes customers would be attributed to a single profile, so give each customer separate batches.
- OpenAI SDK compatibility requests take it. Putting `user_profile_id` in the body of a `/v1/chat/completions` request does nothing, since the API ignores it there.

**Two places differ**

- Amazon Bedrock expects the ID in the request body instead of the header. Other cloud platforms each determine how you send IDs, so check your platform's rules first.
- Claude Managed Agents sessions ignore user profile IDs.